As a beta header, `compact-2026-09-04` belongs to the mechanism that opens experimental features and new model capabilities to developers before those become part of the standard Claude API. This particular header is required for compaction and preserved thinking, where thinking blocks can stay valid in turns kept after an API-written summary. A Python request on a supported model, Claude Fable 5.1, passes it as follows, with `history` holding the messages:

```python
response = client.beta.messages.create(
    model="claude-fable-5-1",
    max_tokens=8192,
    betas=["compact-2026-09-04"],
    messages=history,
)
```